Reading only the main instruction file leaves part of a Skill unexamined, because a bundle for Claude can also carry scripts, images and other resources alongside `SKILL.md`. Each of those files needs review. Warning signs include a network call nobody would expect, an unusual way of accessing files, or an operation with no link to the stated purpose. If the author is unknown or untrusted and you still must use the bundle, this work comes before first use and goes with extreme caution. That full review is the security audit of an Agent Skill.